Editors at a trade magazine change their minds mid-task: they drop in a new interview transcript, pull out a stale press release, then ask what the Claude agent currently has. The Go backend copes by starting a new run for every change.

Those restarts are avoidable. In Claude Managed Agents, a run is a session, and a file attached to it is a resource. The files chosen at creation are only a starting set. The Anthropic Go SDK's beta namespace `client.Beta.Sessions.Resources` works on a session that already exists:

- `Add` attaches an additional uploaded file and returns a resource with its own ID.
- `List` returns the resources attached to the session.
- `Delete` detaches one resource, identified by its resource ID.

The new transcript maps to `Add`, the stale press release to `Delete`, and the editors' question to `List`.